# Decision Guide: Which Request Retrieves a Claude External Key Config on Your Platform

Get External Key reads one external key config by ID. The path always ends in `/v1/organizations/external_keys/` followed by `external_key_id`, the only path parameter, which is a string with a maximum length of 2048. The host and the authentication depend on where you use Claude.

**If you call the Claude API directly,** send the request to `api.anthropic.com` with your API key as a bearer token:

```bash
curl https://api.anthropic.com/v1/organizations/external_keys/$EXTERNAL_KEY_ID \
    -H 'anthropic-version: 2026-10-21' \
    -H "Authorization: Bearer $ANTHROPIC_API_KEY"
```

**If you use Claude Platform on AWS,** the host contains your AWS region, and curl signs the request with SigV4, AWS's request signing scheme. The request also carries a session token and a workspace ID:

```bash
curl https://aws-external-anthropic.$AWS_REGION.api.aws/v1/organizations/external_keys/$EXTERNAL_KEY_ID \
    -H 'anthropic-version: 2026-10-21' \
    --aws-sigv4 "aws:amz:$AWS_REGION:aws-external-anthropic" \
    --user "$AWS_ACCESS_KEY_ID:$AWS_SECRET_ACCESS_KEY" \
    -H "x-amz-security-token: $AWS_SESSION_TOKEN" \
    -H "anthropic-workspace-id: $ANTHROPIC_AWS_WORKSPACE_ID"
```

**If you use Google Cloud (Anthropic managed),** the host is `claude.googleapis.com`, the URL includes your project, and the bearer token comes from `gcloud`:

```bash
curl https://claude.googleapis.com/v1/projects/$ANTHROPIC_GOOGLE_CLOUD_PROJECT/locations/global/claudeOrganization/invoke/v1/organizations/external_keys/$EXTERNAL_KEY_ID \
    -H 'anthropic-version: 2026-10-21' \
    -H "Authorization: Bearer $(gcloud auth application-default print-access-token)"
```

All three requests send `anthropic-version: 2026-10-21`, although that header is an optional string on this endpoint. Of the three, only the AWS request uses access keys and the `anthropic-workspace-id` header. The other two authenticate with an `Authorization: Bearer` header and differ in the origin of the token: an Anthropic API key in one case, a `gcloud` application-default access token in the other.